An organization that joined the claude.ai research preview of MCP (Model Context Protocol) tunnels cannot treat its existing settings page as proof of access. It must ask for access before it upgrades, even though the page is already there. In other Claude Enterprise organizations, the page shows up after Anthropic grants access, visible to members with the Owner or Primary Owner role as **Tunnels** under **Organization settings**.